**Q: Some long-running sessions were already edited weeks before we planned the Claude Opus 5.6 move. Too late to undo. What are the choices?**

There are two, and they apply whether the edit already happened or the migration needs one, such as a changed tool definition. They matter only if the edit would fail the prefix check, where the Claude API confirms that the system prompt, tools, and messages before a returned thinking block are unchanged.

First, finish those conversations on your current model, without the migration changes. Second, move them to Claude Opus 5.6 and have the API drop the failing thinking blocks, using the `thinking-binding-controls-2026-08-01` beta header and `"prefix_mismatch_behavior": "drop_block"` under `thinking.block_binding` on each remaining request. Dropping loses the reasoning in those blocks and can raise output tokens, so it's a stopgap.